**I keep putting my deployment's ID into `/v1/deployment_runs/...` on the Claude API. That's what goes in the URL, right?**

No, that path expects the ID of the run itself. The beta Get Deployment Run endpoint for Managed Agents, `GET /v1/deployment_runs/{deployment_run_id}`, has one path parameter. It is named `deployment_run_id`, it is a string, and it is the unique identifier of the deployment run, meaning the record of a single execution of a deployment.

The deployment's own identifier appears elsewhere: the example response carries it in a separate `deployment_id` field next to the run's `id`. Put the run's identifier in the URL:

```bash
curl https://api.anthropic.com/v1/deployment_runs/$DEPLOYMENT_RUN_ID \
    -H 'anthropic-version: 2026-10-21' \
    -H 'anthropic-beta: managed-agents-2026-04-01' \
    -H "Authorization: Bearer $ANTHROPIC_API_KEY"
```